If an organization on Claude Models on Google Cloud (Anthropic managed) wants Enterprise Frontier Safeguards (EFS, in beta) again after one particular exit, it has to create a new workspace and put it on the **Enterprise Frontier Safeguards** card. The exit that leads to this is a Claude Console choice which takes the existing workspace off EFS: the **Legacy ZDR** card, short for Legacy Zero Data Retention, on the workspace's Data retention page.